**Once a customer is approved for Enterprise Frontier Safeguards, I store a single boolean and treat all the features as on for good. Any flaw in that?**

One boolean loses information you need. On a Claude Platform user profile, `programs.efs.status` (`Programs.Efs.Status` in C# and Go) is the overall Enterprise Frontier Safeguards (EFS) status, while `programs.efs.features` says what the approval covers. A feature can turn `inactive` with the overall status still `active`, so this state is possible:

```json
{
  "status": "active",
  "features": {
    "data_retention_exemption": { "status": "active" },
    "cmek": { "status": "active" },
    "storage": { "status": "active" },
    "human_review_exemption": { "status": "inactive" }
  }
}
```

Keep each feature's status separately. A feature becoming `inactive` is one case in which Anthropic sends a `user_profile.program_status_updated` event.